**A colleague at another company told me to flip "Block other accounts after a member signs in" for Claude Desktop. I've looked all over our admin console and it isn't there. Am I on the wrong page?**

You may be on the right page and still not have it. The switch and the **Allowed organizations** row sit under **Desktop sign-in** on the **Connection** page of the Enterprise Admin Console, but they appear only for an organization that has turned the switch on at some point or already has a saved list. If yours has done neither, the console hides both. In that case, restrict Claude Desktop sign-in through device management, by deploying the `forceLoginOrgUUID` key in a managed profile, or at the network level with tenant restrictions.